A platform engineer already runs build jobs on separate machines and only needs something to stand between those jobs and the network. Wrapping a child process is no use to her, because the workload does not live on the host she controls.

The Anthropic Sandbox Runtime (srt) has a mode for this case. `srt proxy` runs only srt's HTTP proxy, with no sandboxed child, and is meant for a host that runs the workload elsewhere. The same proxy is available as a single-file executable named `srt-proxy`, which this command builds:

```bash
bun run build:srt-proxy
```

Before wiring it in, she reads `docs/srt-proxy.md` in the `anthropics/sandbox-runtime` repository. That document covers the command line, the protocol for the decider (the separate process that approves requests), and the security model.